Board-game rules leave little room for fuzzy wording, since one shifted phrase can change who wins a round. A small publisher uses Claude to draft rulebook sections, and its designer worries that marking the text as AI-generated might nudge sentences into saying something different or make them clumsier to read. She asks the developer to schedule an additional editing pass to undo the damage.

The mark in question is Anthropic's text watermark, which appears in text generated by supported Claude models. It does not change the output's meaning, its quality, or its readability. It also adds no tokens or hidden characters.

The publisher's normal rulebook review can continue as before, with no separate pass aimed at the watermark. The developer doesn't need to adjust requests or response handling for it either.